A settings download made by Claude Code older than 2.1.336 gets flagged in the Enterprise Admin Console whenever hooks are present in the saved JSON or in a group's JSON. A member's most recent download of this kind is visible when it's their last download, and also when it arrived within the 24 hours preceding their last one. With **Report desktop usage to this organization** turned on, the flag sits in the Desktop usage page's Team table as a badge labeled **Hooks ignored**.